No client data is needed when Anthropic's Claude for Financial Advisors plugin demonstrates CAIS's assistant to a new advisor during onboarding. The demonstration avoids client data because it uses an education question with no client named in it. The material that answers such a question is CAIS's education content, called CAIS IQ, and the assistant that answers from it is CAISey.